**Choosing a pre-built Agent Skill by task**

The file you want from the Claude API points to the pre-built Agent Skill (an Anthropic-provided package of task expertise) that fits. To make or revise a presentation, use PowerPoint, identified as `pptx`. Building or analyzing a spreadsheet calls for Excel, `xlsx`. Writing or editing a document belongs to Word, `docx`. Generating a PDF document is the job of the PDF Skill, whose identifier is `pdf`. Those four make up Anthropic's pre-built set in the API.